Usage analytics, an option for organizations that manage Claude Desktop on 3P (third-party mode) from the Enterprise Admin Console, also covers an activity outside the desktop app. While it is on, Anthropic records settings downloads made by Claude Code outside Claude Desktop. Each download record includes the user's Claude account ID, the time, and the Claude Code version. These records come in addition to the session, token, and estimated-cost counts that users' apps report.